**`file_id` and `content` inside an outcome rubric**

`file_id` and `content` are the two ways a rubric object carries grading criteria in a `user.define_outcome` event of Claude Managed Agents (beta). When the rubric's `type` is `"file"`, `file_id` identifies the file that holds the criteria. When its `type` is `"text"`, `content` holds the criteria themselves, in the form `{type: "text", content}`. One of the two forms is always present, because `rubric` is required. The file form looks like this:

```json
"rubric": { "type": "file", "file_id": "file_01..." }
```